**Porting a research agent from hosted to self-hosted: what might not carry over?**

*Our agent looks things up online. If I copy its definition from hosted Managed Agents to our self-hosted server, can I count on identical tools and fields?*

Not automatically, and there are three things to check. First, a self-hosted Claude Managed Agents server lets agents search or fetch only after web tools are turned on, so do that before testing the agent. Second, which web tools exist at all depends on the server's inference provider. Third, some of the fields in an agent definition (where you set the model, system prompt and versions) depend on the inference provider as well. Find out which provider your server uses before you assume that the hosted definition works unchanged.